Kenji, a site reliability engineer, is writing a saved Claude Code prompt that only needs to read files and run Git. He would like to limit what it can use to those two things.

The `allowed-tools` field in slash command frontmatter restricts tool access. Frontmatter is the YAML settings block at the top of the command's Markdown file. The plugin-dev command-development skill gives `Read, Bash(git:*)` as its example value, which matches Kenji's case:

```markdown
---
description: Brief description
allowed-tools: Read, Bash(git:*)
---
```

The value lists the Read tool and a Git pattern for the Bash tool, separated by a comma. The skill's best practices advise using the most restrictive `allowed-tools` setting, so Kenji lists only the tools his command needs.